At a planning meeting for a flight-school study assistant, the team agrees that a question Claude declines should go to a second model. Nobody agrees on who should do the resending.

Claude Platform offers three routes:

- **Server-side fallback**, where the API performs the retry. It comes first wherever it's available, because it needs a single request instead of two.
- **Client-side fallback** (beta), where middleware in the Claude SDK resends the refused request to models the team lists. It covers SDK callers whose model or platform has no API-side retry.
- **A hand-written retry with fallback credit**, meant for apps that call the API over HTTP or need custom logic.

The team checks for server-side availability first. One caution applies if both are in use: a request that sets `fallbacks` raises an error on a client with the fallback middleware, so it must come from a client without middleware.